A role on Claude Platform determines whether its holder may create a Developer API key, the secret that code uses to call Claude. Confirm that yours grants this before you open the API keys page in the Claude Console. If **Create key** turns out to be disabled, or doesn't appear at all, there are two possible explanations. One is that your role lacks the permission. The other is that an organization admin has switched key creation off.